Scan is the first of four key features of the MuleSoft MCP server named in the MuleSoft plugin listing in the Claude marketplace (MCP stands for Model Context Protocol). According to that listing, Scan automatically surfaces services across AWS Bedrock, Kong, Apigee, Google Vertex and more. The listing stresses that this happens without manual cataloging, so the services are brought to light by the feature rather than entered by hand.